**Timeline: agent view and background sessions in Claude Code 2.1.139 to 2.1.142**

Claude Code is Anthropic's agentic coding tool for the terminal. Its support for running several sessions at once developed over these releases.

**2.1.139.** Agent view arrived as a Research Preview. It is a single list of every Claude Code session, whether the session is running, blocked on the user, or done. The command `claude agents` opens it. The same release added `/goal`, which sets a completion condition so that Claude keeps working across turns until the condition is met.

**2.1.141.** The session list gained a directory filter:

```bash
claude agents --cwd <path>
```

Background agents launched with `/bg` or `←←` began to preserve the current permission mode; before this release they reverted to the default. Empty, idle background sessions left over from pressing `←` were now retired automatically by the daemon after 5 minutes. For problems that span more than the current session, `/feedback` could now include recent sessions, from either the last 24 hours or the last 7 days.

**2.1.142.** Eight flags were added to `claude agents` to configure the background sessions it dispatches:

- `--add-dir`
- `--settings`
- `--mcp-config`
- `--plugin-dir`
- `--permission-mode`
- `--model`
- `--effort`
- `--dangerously-skip-permissions`

The changes fall into three groups: 2.1.139 supplied the list itself, 2.1.141 added scoping, cleanup and permission-mode carryover, and 2.1.142 let the person launching the view choose directories, settings, MCP configuration, plugins, permissions, model and effort for dispatched work.